A team runs a coding agent that fixes failing tests in a repository, and each task takes around 40 turns against the Claude API. Their bill climbs much faster than the number of turns, and they are debating which cost reduction to try first.

Prompt caching should come first. Every turn of an agentic task resends the system prompt, the tool definitions and all prior turns, so task cost grows with roughly the square of turn count. Caching leaves the resending in place and reprices already cached input to the model's cache-read rate, a small fraction of base input price. In Anthropic's published runs it was the largest single cost lever on every model and benchmark measured, and it cut agent-loop cost several-fold at high cache hit rates. That result is directional, so the team should confirm it on their own workload. Caching does not lower output quality, and it stays on permanently.